**Q: Do my Claude Code permission rules apply to anything a plugin brings in, or does a plugin bypass all of them?**

They apply to the parts that Claude invokes as tool calls. Two cases qualify. One is a call to a tool from an MCP server the plugin declares. The other is a Bash command that runs an executable from the plugin's `bin/` directory. Both are tool calls made by Claude, so your permission rules govern them. The rules don't extend to code the plugin runs by itself: hooks, monitors, MCP and LSP server processes, and processes started by a mod aren't covered, and Claude Code runs them outside the sandbox.